When code in the anthropics/claude-cookbooks repository needs an API key, it reads the value with `os.getenv()` or from `os.environ`, after `dotenv.load_dotenv()` has been called. The `.env` file, where a developer adds their `ANTHROPIC_API_KEY`, must never be committed to the repository. This is the first of the Key Rules in the Claude Cookbooks CLAUDE.md, listed under API Keys.